**Q: What should I check in the results of my Claude app's eval before I post the numbers to the team?**

Go through every metric on every row and confirm that each one is present and plausible. Four patterns are almost never real measurements:

- a `cost_usd` of `$0.00`
- a `latency_s` of `0.0`
- an empty `usage`
- a metric that is a flat constant across all cases

Do this check before any number appears anywhere, whether in a chat message, a metrics file or an HTML report. The overall score can't replace a row-by-row look. If you spot one of these patterns in output you're about to share, stop and don't present it until you have found the cause.